**`client.messages().create()` and `message.text()`**

In the Anthropic SDK for Rust (the `anthropic` crate, in public beta), `client.messages().create(params).await?` sends a request to the Claude API and returns a message. Here `client` is a `Client` and `params` is a `MessageCreateParams` value. Calling `text()` on the returned message gives the text of the response:

```rust
let message = client.messages().create(params).await?;
println!("{}", message.text());
```